A university's channel inventory tool loops through each department's Slack workspace, yet the campus-wide announcements channel never appears, even though Claude is used there.

The departments belong to a Slack Enterprise Grid, which groups several workspaces under one company. In the Claude Tag API (beta, Claude Enterprise organizations only), a channel shared with a whole Grid can be stored under the Grid's own Slack ID instead of a workspace's ID. That ID is the Slack org ID, which starts with `E`. It appears as the `slack.workspace_id` of such a channel.

To get those channels, the tool adds one more call to List Slack Channels, passing the Grid's ID as `slack_workspace_id`. The parameter is `slackWorkspaceId` in the Java SDK, `slackWorkspaceID` in PHP, and `SlackWorkspaceID` in C# and Go. The same check applies when a lookup under a department's workspace ID returns an empty list.